While listing a vault's credentials from Terraform, a backend developer needs the request to carry one more beta flag, and he wonders whether adding it will displace the flag that Claude Managed Agents already uses. In the Anthropic Terraform provider (public beta), the `anthropic_beta_vault_credentials` data source always sends `managed-agents-2026-04-01` in the `anthropic-beta` header. Its optional `betas` argument, a List of String, only adds to that header. The values in `betas` go out in addition to `managed-agents-2026-04-01` and in addition to the provider's own `betas`. He therefore lists just his extra values and doesn't need to repeat the one that is always sent.

```hcl
variable "vault_id" {
  type = string
}

variable "extra_betas" {
  type = list(string)
}

data "anthropic_beta_vault_credentials" "all" {
  vault_id = var.vault_id
  betas    = var.extra_betas
}
```